**Getting pending server tool calls moving again**

Pending server tool calls in a paused Claude API turn get executed by the API after you send back the token from the paused response; only skipped calls stay unrun. Include the most recent container ID in each of these resuming requests whenever the turn has returned a `container` object. There is no partial block to deal with at this kind of stop. You recognize it as a `pause_turn` response, which carries `stop_details.resumption` when the request enabled Resumable Messages, the beta with header `resumption-2026-10-08`.